**Switching model or permission mode while an agent runs**

Changing a Claude Agent SDK session's model or permission mode partway through is possible when the session was started with streaming input, meaning it receives a series of user messages. In Python, the iterator from `query()` has no control methods, so you need a `ClaudeSDKClient` and its `set_model()` and `set_permission_mode()` methods. In TypeScript, keep the object that `query()` returns and call `setModel()` and `setPermissionMode()` on it.

```python
from claude_agent_sdk import ClaudeAgentOptions, ClaudeSDKClient

async def main():
    options = ClaudeAgentOptions(model="claude-sonnet-5")
    async with ClaudeSDKClient(options=options) as client:
        await client.set_model("claude-opus-5")
        await client.set_permission_mode("acceptEdits")
```